**Onboarding memo: when our agent may write a file**

To new maintainers: our agent calls `claude-opus-5-6` through a manual streaming loop in the Anthropic Python SDK. Its `write_file` tool uses `eager_input_streaming`, which means that input reaches us as it is generated and without validation by the server. Please keep these rules intact when you edit the loop.

**A write needs three approvals.** The turn stopped with `tool_use`, `block.input` carries the types we expect, and the path lands inside the project root. Dropping one is unsafe, since a type check says nothing about where a path leads.

**The presence of a `tool_use` block is not permission.** Two stop reasons show why. On `refusal`, the content can include a call that was cut off partway through its input. We `break`, as we do for `end_turn` or a reply with no tool calls, and the block is never executed. On `max_tokens`, a truncated input parses into an object that appears complete. We raise and retry with a larger `max_tokens`. That test sits below the exit for replies without tool calls, so it fires only when the truncated turn has calls in it.

**Paths are untrusted model output.** A `..` segment, an absolute path or a symlink can carry a write out of the project. Resolve first, then compare:

```python
ROOT = Path.cwd().resolve()
target = (ROOT / args["path"]).resolve()
if not target.is_relative_to(ROOT):
    tool_results.append({"type": "tool_result", "tool_use_id": block.id, "is_error": True,
                         "content": "path escapes the project root"})
    continue
```

In this snippet `args` is the validated `block.input`. When the check passes, hand the tool `str(target)` in place of the path as it arrived.